**Q: Some older models and a bunch of claude.ai connectors seem to have vanished from my lists in Claude Code for VS Code. Were they removed?**

They were most likely folded rather than removed. Claude Code 2.1.334 (December 1, 2026) improved lists in the new look of Claude Code in VS Code: older models began folding under "More models", and claude.ai connectors that you never connected began folding behind a single row. Look under "More models" for an older model, and behind that one row for a claude.ai connector that you have never connected. The same release also made low, wide panels and questions show more rows in the new look.